# Explainer: who can reuse a thinking block

A thinking block is the part of a Claude API response that holds the model's reasoning. Multi-turn applications send these blocks back with the conversation, and recent models restrict where that works.

In the Sonnet line, the restriction began with Claude Sonnet 5.5, which tied thinking blocks to the model and the conversation. It was one of five breaking changes from Claude Sonnet 5. The other four were a 400 for `thinking: {type: "disabled"}`, a 400 for forced `tool_choice`, the need for the `computer_toolset_20260801` toolset for computer use on the Claude API and Google Cloud, and the advisor tool's rejection of Claude Opus 4.8, Claude Opus 4.7 and Claude Sonnet 5 as advisors.

Claude Opus 5.6 and Claude Sonnet 5.6 set two boundaries. Their blocks don't carry to earlier models, and they work only in the account that produced them or in a linked account.

Consider a developer who records production conversations on Opus 5.6 and replays them for debugging. Replayed from an unlinked test account, the recorded blocks don't work. Replayed against Claude Opus 5.5 for comparison, they don't carry over either.

New projects meet these rules early, because Opus 5.6 is the current Opus and the default model, and its thinking is always on (default effort `medium`). It offers 1M context and 128K max output at Opus 5.5's price: $4 / $20 per million input / output tokens and $0.20 for cache reads. It also requires 30-day data retention unless Anthropic has authorized the organization to use it with zero data retention.